**512×512px and 256×256px: image sizes for a Claude Desktop extension**

At 512×512px, an image matches the recommended size. At 256×256px, it meets the minimum, and anything smaller, such as 128×128px, falls short. The file format also matters: it has to be PNG with transparency. These values govern the optional icon, `icon.png` or a file at a custom path, that a developer adds to an MCP Bundle, the `.mcpb` archive that holds a local MCP server for Claude Desktop.